**The `/dataviz` skill in Claude Code**

`/dataviz` is a skill that Claude Code added in version 2.1.198. It supplies design guidance for charts and dashboards, and it comes with a color-palette validator that can be run. As a slash skill, it is invoked by its name:

```
/dataviz
```

The Claude Code changelog lists it among the additions of that release.